**Q: I'm wrecked at the end of every on-call week, and my handoff notes are usually two lines in Slack. Can Claude write a proper one for me?**

Yes, Claude Cowork can write an on-call handoff brief, which is a summary of everything that happened on your shift, prepared before you log off. The brief covers three kinds of events: the pages you received, the escalations that customer support (CS) raised, and the production deploys that shipped. The goal is that the next engineer in the rotation doesn't start blind because you were too tired to write it up. Claude Academy lists this as an Engineering use case for Claude Cowork that takes about 10 minutes.